**Q: My workflow makes several Zoom API calls in a row and sometimes dies halfway because of a missing permission. Can I catch that before anything runs?**

The chain validation pattern in the Zoom plugin's authorization-patterns reference (anthropics/knowledge-work-plugins repository) checks permissions before any step executes. In your own backend, `validateChainPermissions` gathers every operation's `requiredScopes` into a Set and compares them with the token's OAuth scopes. It returns `{ valid: true }`, or `valid: false` with the `missingScopes` and a message.

```javascript
async function validateChainPermissions(operations, tokenScopes) {
  const allRequiredScopes = new Set();

  for (const op of operations) {
    for (const scope of op.requiredScopes) {
      allRequiredScopes.add(scope);
    }
  }

  const missingScopes = [...allRequiredScopes].filter(
    scope => !tokenScopes.includes(scope)
  );

  if (missingScopes.length > 0) {
    return {
      valid: false,
      missingScopes,
      message: `Cannot complete operation chain. Missing scopes: ${missingScopes.join(', ')}`
    };
  }

  return { valid: true };
}
```